Auto-stop, the work poller option that posts a stop signal after the iterator exits, is switched off whenever a Claude Managed Agents self-hosted worker passes claimed items to the SDK's item handler. The handler (`handle_item()` in Python, `handleItem()` in TypeScript, `HandleItem()` in Go) force-stops the item itself. Each SDK spells the disabled setting differently:

- Python: `auto_stop=False`
- TypeScript: `autoStop: false`
- Go: `AutoStop: param.NewOpt(false)`

A webhook-driven drain loop, which feeds every claimed item to the handler, uses this setting.